Before doing substantive work on regulatory comment periods, Claude is told by the `comments` skill to load another skill first. The reason is that the comment-tracker.yaml schema, the per-send Slack confirmation rule and the meaning of the `comment-decision` `gap_type` are documented there. In the regulatory-legal plugin of Anthropic's claude-for-legal GitHub repository, the reference skill containing those three items is gap-surfacer.